**I keep our asset inventory in Rapid7, and Claude accounts are a blind spot. How can I see who actually has access?**

Rapid7 Surface Command can pull that in through the Claude Compliance API. It brings your Claude Enterprise organizations, users, roles, groups, and settings into its unified asset and identity inventory. Each Claude account is then correlated with identity provider, endpoint, and cloud data, which shows your security team who has access to Claude and where privileged access creates risk.

If you have several linked Claude Enterprise organizations, pay attention to who creates the access key. The Primary Owner can create a key covering every linked organization, while Owners can only create keys limited to their own organization.